**`CLAUDE_CODE_GZIP_REQUEST_BODIES`**

`CLAUDE_CODE_GZIP_REQUEST_BODIES`, set to `0`, turns off gzip compression of the Claude API, telemetry and artifact publish request bodies that Claude Code sends to `api.anthropic.com`. By default, Claude Code compresses large request bodies on direct connections. It skips compression when you send requests through a proxy, configure a client certificate, or set `NODE_EXTRA_CA_CERTS`. Use `0` if a TLS-inspecting proxy that Claude Code can't detect mishandles compressed requests.

```bash
export CLAUDE_CODE_GZIP_REQUEST_BODIES=0
claude
```